Cleanup day at a furniture-assembly helper app: the admin signs in with the Claude CLI and tries to remove a trace export pointing at a vendor that the team dropped. The request fails, and so does an attempt to edit the export. His shell profile exports an API key for everyday development.

That export is an OpenTelemetry destination, the setting that tells the Claude API where to send spans. On the Claude API, when `ANTHROPIC_API_KEY` is set, the SDK and the CLI send it instead of the sign-in or token, which can make a request to add, change, or delete a destination fail. He clears the variable and repeats the request:

```bash
unset ANTHROPIC_API_KEY
```

He can also delete the destination in the Claude Console, with **Delete** in the **More actions** menu on its page.